After moving a gym booking assistant to Claude Haiku 5.5, its developer notices that finished membership transfers sometimes go unmentioned. It happens when a member writes something new just as the transfer completes, and the code packs both into one message.

The transfers use async tools on the Claude Messages API: the slow call gets a `tool_result` with `status: "running"`, and the outcome follows as a late result with the same `tool_use_id`. The general rule after Claude ends its turn is to put a ready result before the user's text in the same message. Claude Haiku 5.5 disregards a late result more often when the user's text shares the message, so split them on this model:

1. Send the late result in a request of its own.
2. Wait for Claude's response.
3. Send the member's text in the next request.